A practice profile left at the old cache location, `~/.claude/plugins/cache/claude-for-legal/ai-governance-legal/*/CLAUDE.md`, can be carried forward in Anthropic's `ai-governance-legal` plugin. Two conditions apply: the file is populated, with no `[PLACEHOLDER]` markers remaining, and no profile exists yet at `~/.claude/plugins/config/claude-for-legal/ai-governance-legal/CLAUDE.md`. When both hold, the file is copied to that config path and the user is told what was moved over. The `cold-start-interview` skill handles this migration.